**`BetaRefusalFallbackMiddleware` in the Python Claude SDK**

`BetaRefusalFallbackMiddleware` is Python's client-side refusal fallback middleware (beta): it retries refused beta-namespace Create a Message calls using a list of fallback entries. Its state object comes from `BetaFallbackState()` and is passed with a `with` block:

```python
state = BetaFallbackState()
with state:
    ...  # beta Create a Message call
```

If a non-streaming retry returns an error, the Python SDK raises that error.